**Designing automated secret rotation for Claude Tag. If my service creates every credential through the API, can I assume it can always update them later?**

No, plan for the case where it can't. With the Claude Tag API (beta, Claude Enterprise organizations only), a Bundle credential that you added can become read-only after someone changes it in claude.ai. A credential is read-only when, for example, it has a setting that the API lacks, such as a limit on HTTP methods, or when it isn't enabled. From then on the API can't rotate its secret: the update returns `400` with `credential_read_only`.

Have the rotation service fetch the credential with `GET /credentials/{credential_id}`, check `read_only`, and alert a person when it is `true`, because that credential is now changed in claude.ai.